Claude for Google Workspace, the beta Claude sidebar for Google's Docs, Sheets, and Slides, offers an extra review option in Google Docs. The user can prompt Claude to propose its text changes as cards. Each card is then accepted or rejected individually, in a way similar to suggestions, so some proposed changes can be kept while others are turned down.